`SystemTextBlockParam` is a type that the Claude C# SDK does not define. A system prompt written as blocks is made of plain `TextBlockParam` objects. They are assigned to the request's `System` property, whose type `MessageCreateParamsSystem?` is a union that takes either a `string` or a `List<TextBlockParam>`.

```csharp
System = new List<TextBlockParam> {
    new() { Text = longSystemPrompt },
},
```